**Troubleshooting Stop Work calls on Google Cloud (Anthropic managed)**

Stop Work is the beta endpoint that shuts down a work item, which is a unit of work in a self-hosted environment. This is the complete request for Google Cloud (Anthropic managed):

```bash
curl https://claude.googleapis.com/v1/projects/$ANTHROPIC_GOOGLE_CLOUD_PROJECT/locations/global/workspaces/$ANTHROPIC_GOOGLE_CLOUD_WORKSPACE_ID/invoke/v1/environments/$ENVIRONMENT_ID/work/$WORK_ID/stop \
    -H 'Content-Type: application/json' \
    -H 'anthropic-version: 2026-10-21' \
    -H 'anthropic-beta: managed-agents-2026-04-01' \
    -H "Authorization: Bearer $(gcloud auth application-default print-access-token)" \
    -d '{}'
```

**You are unsure the request is built correctly.** Compare your URL with the one above segment by segment: the project, `locations/global`, the workspace, `invoke`, and then the `/v1/environments/.../stop` path. The bearer token is the output of `gcloud auth application-default print-access-token`.

**The call returned HTTP 400.** Open the response body and look at `error.details.error_code`. Stop Work has two error codes of its own with this status: `claude_code_key_creator_not_member` and `organization_on_hold`.

**The failure matches neither code.** Those two codes are not the only possible failures. Like every method, Stop Work can also return the general HTTP errors.

**The call returned 200 and your parser cannot find a field.** A success carries a `BetaSelfHostedWork` object, the resource that represents the work item. In a sample response its top level holds `id`, `type` (the value `"work"`), `state`, `environment_id`, `data`, `metadata` and `secret`. It also holds six timestamps: `created_at`, `acknowledged_at`, `started_at`, `latest_heartbeat_at`, `stop_requested_at` and `stopped_at`.

**Your code reads the wrong `id` or `type`.** Both names appear twice in the sample response. The top-level pair has `type: "work"`, and the pair nested inside `data` has `type: "session"`.